While adding paging to a search tool, Lucía, a junior developer at a recruiting agency, gets stuck on the arithmetic. She needs to know where the following batch starts, whether there is one, and how to leave the pointer out on the final batch.

The pagination example in the mcp-builder skill's SDK v2 guide, part of the anthropics/skills repository, does it in three pieces:

```typescript
const nextOffset = offset + users.length;
const hasMore = data.total > nextOffset;
// inside the page object:
...(hasMore ? { next_offset: nextOffset } : {})
```

The next starting point is the current `offset` plus the number of users actually returned. More results exist when `data.total` exceeds that number. The spread adds `next_offset` when `hasMore` is true and contributes an empty object otherwise. With `offset` at 0, 20 users returned and a total of 45, `nextOffset` is 20 and `hasMore` is true.